**Our developers open HTML files from SSH and WSL sessions in the Claude desktop app. Can I stop the scripts in those files from executing?**

Set `disableRemotePreviewScripts` to the JSON Boolean `true` in managed settings, the only scope where the key is allowed. For SSH and WSL sessions, two things change. HTML previews in the Browser pane no longer run scripts, and the **Files** pane displays those sessions' HTML files as code.

Browsing external sites in the Browser pane keeps working as before, because this key doesn't touch it. Check app versions first: the Browser pane behavior needs Claude Desktop v5.1231.0 or later, and the file pane behavior needs v7.37095.0 or later.